**How many times does each plugin eval case run?**

*I'm new to testing Claude Code plugins. My suite has only a few cases, but I see many more runs than that. What decides the count, and can I change it?*

Each case runs several times, and `claude plugin eval --runs <n>` sets how many. The number is per case and per arm. An arm is one side of the comparison: with your plugin loaded, or the no-plugin baseline. When a case runs both arms, each arm gets that many runs.

Without the option, Claude Code uses the `runs` value in each case, and a case with no `runs` value runs 3 times.

```bash
claude plugin eval . --runs 5
```

Every run is a real model call on your account, counted against your plan's usage or your API bill.